**Q:** Pretty new to Go. How does Claude know which arguments my tool accepts, and which are mandatory? Is there a config file somewhere?

**A:** No separate file is involved. With the beta tool runner in the Anthropic Go SDK, you describe the tool's input as a Go struct, and the SDK generates the input schema automatically from the struct's `jsonschema` tags:

```go
type GetWeatherInput struct {
    City string `json:"city" jsonschema:"required,description=The city name"`
}
```

Here the `json` tag names the argument `city`. The `jsonschema` tag marks it as `required` and gives it the description "The city name"; a comma separates the two settings. To connect the struct to a tool, use it as the input type of the handler that you pass to `toolrunner.NewBetaToolFromJSONSchema`, for example `func(ctx context.Context, input GetWeatherInput)`. The handler then reads the value as `input.City`.